**Prefix of a thinking block**

The prefix of a thinking block, in Claude Platform's terms, is everything that preceded the block in the request: `system`, `tools`, and every earlier message. On models with preserved thinking, such as Claude Sonnet 5.5 and Claude Mythos 5.2, the prefix check compares this content when the block is sent back. The comparison targets the prefix because the reasoning inside a block is about exactly that material. In a long conversation, a later block has a longer prefix, since more messages stand before it.